**Q: I assumed the Outlook add-in for Claude was still a beta for Enterprise customers only. Can I use it on another plan, or with no Claude account at all?**

It is neither a beta nor limited to Enterprise. Claude for Outlook, the add-in that brings Claude into the Outlook inbox and calendar, is generally available on four plans: Pro, Max, Team, and Enterprise. The Free plan does not include it.

There is also a route that needs no Claude account. If you connect through a third-party platform, you can use the add-in without one, and Claude for Outlook is generally available that way too.